A construction-bid estimator serves competing contractors, each paying for their own Claude usage. During staging, a tester deliberately sends contractor A's credential on a request that identifies contractor B. The call is rejected, and he wonders whether to file a bug.

The rejection is the expected result. In Linked billing, part of Claude Platform OAuth (a Beta Service), each customer's Claude organization is tied to one of the app's user profiles, and the customer's OAuth access token can bill only that customer. A request with the token that names another of the app's user profiles gets `400 invalid_request_error`, which confirms that the token is limited to its own customer.

Normal requests avoid the mismatch easily. On `/v1/messages` and `/v1/chat/completions`, the access token alone bills the customer, with no `anthropic-user-profile-id` header or `billing_policy` needed.